**Worked example: finding a drug regulation plugin for Claude**

Suppose an analyst uses Claude and wants a plugin whose subject is how drugs are regulated around the world. The analyst opens the Cortellis listing in the Claude marketplace and checks it against a short list of needs.

The first check is subject matter. The listing says the plugin is for "global drug regulatory data and intelligence", so both the topic, drug regulation, and the worldwide scope match what the analyst wants.

The second check is the provider. Cortellis is by Clarivate, so the analyst records Clarivate as the company behind it, with the Claude marketplace as the place where it is listed.

Next comes the technical form. The plugin is the Cortellis Regulatory Intelligence MCP server. An MCP (Model Context Protocol) server is a component that exposes outside data or tools to an AI application.

Last is the plugin's status. The listing marks Cortellis as "Anthropic verified", and it offers a "View source" link under "Plugin source".

The analyst's note reads: Cortellis, an Anthropic verified marketplace plugin, is Clarivate's MCP server for global drug regulatory data and intelligence.